**`guide_short_code`, `guide_id` and `guide_name`**

`guide_short_code` is a required string on the `claude_code_team_onboarding_guide_updated` activity in the Claude Compliance API feed (`GET /v1/compliance/activities`). It is the short code that identifies a Claude Code team onboarding guide, the public URL handle shown in the guide's share link. `guide_id` is optional and holds the guide's tagged ID. A third field, `guide_name`, is withdrawn and never populated.